The `page` parameter takes the `next_page` value from the previous response when you list Safety Cases or Safety Notices (Anthropic's messages about cases or your organization) in the beta Safety Cases API, part of the Compliance API. Keep requesting until `next_page` is `null`, since a short or empty page can still have more behind it. The value belongs to a single list result. Sending it with different filters or a different order produces a 400 error, so discard it when the polling run ends.